**Hand-editing a generated manifest**

A gym chain's developer changes settings by opening the big YAML file that was applied to the cluster and patching lines by hand. It is the file behind Claude's access to class schedules, and he wants a repeatable method.

For a Claude Enterprise MCP tunnel deployed with `kubectl apply`, edits belong in `values.yaml`, and the manifest is rendered from the chart. From the directory that holds `values.yaml`, with the chart version and digest that he verified:

```bash
helm template mcp-tunnel \
  oci://us-docker.pkg.dev/anthropic-public-registry/charts/tunnel:<chart-version>@<chart-digest> \
  -n mcp-tunnel \
  -f values.yaml > rendered.yaml
```

He then deploys the output with `kubectl apply -f rendered.yaml`, or with Kustomize, and watches the result with `kubectl -n mcp-tunnel rollout status deployment/mcp-tunnel`. Any `networkPolicy` edit needs checking beforehand, since it applies to running pods immediately.